Ask Claude for research or a first draft grounded in the organization's own documents, and review the result before putting it to use: that two-part routine shapes every step of a grant workflow on Claude Academy. Claude's output is never the last stage of a step, because the user's review follows it. The workflow built this way is "Find funders and report on grants with Claude for Nonprofits".